Gateways and frameworks sometimes adapt each request to the model ID it names. With Claude Opus 5.6, such a tool needs a release that recognizes `claude-opus-5-6`. A release that doesn't know the ID might reject it outright, or it might send settings that Claude Opus 5.6 rejects. Checking the release in use is part of updating the model ID.